An engineering manager reviewing her team's Claude Code usage finds it higher than expected. Watching a few people work, she sees them hop between models, adjust effort and shrink the conversation in the middle of debugging.

Each of those moves can lower the prompt cache hit rate, meaning how much of a request is reused instead of fully processed. Two working habits help:

- Pick the model and effort level at the top of a session. Every model has its own cache, and on most models every effort level does too, so a change recomputes the entire request.
- Save `/compact` for natural breaks between tasks. Compacting the conversation is among the actions that can make the next request miss part or all of the cache.

The fewer changes made mid-task, the higher the hit rate. An invalidation costs one slower, more expensive turn before the new content is cached.